Nkechi manages procurement for a school district. Her updates often end with open questions for the superintendent, such as whether to renew a bus contract, and the questions sit unanswered for weeks.

One tip in the Operations plugin's status-report skill, from Anthropic's anthropics/knowledge-work-plugins repository, is to make decisions easy: "For each decision needed, provide context and a recommendation." Instead of a bare question, leadership gets the reason the decision matters and a proposed answer. The skill's Decisions Needed table is built for this, with a row shaped like so:

```markdown
| [Decision] | [Why it matters] | [When] | [What I recommend] |
```

For the bus contract, Nkechi's `/status-report` output would state the decision, why it matters, its deadline and her recommended action.